To judge a business rule, a reviewer using Claude Code's code-modernization plugin sees its title, a plain-English statement, a one-line Given/When/Then, the code lines it cites (written `file:line`) and, where one exists, its suspected defect or SME question. All of this forms a single question headed by the rule's id, such as `RULE-004`. No more than four rules go into one call, and ordinary chat text is ruled out as the channel: Claude is instructed to use the AskUserQuestion tool. This question format is set by the plugin's `modernize-review` command.